Mei inherited a chat application that pulls reference material from a Model Context Protocol (MCP) server. A colleague asked her how the app tells the server which piece of data it wants, and she could not explain the exchange.

The app is reading MCP resources, the read-only data that a server exposes. Each resource is reached through a URI, which is essentially an address, for example `docs://documents`. The exchange has two steps. When the client needs data, it sends a ReadResourceRequest containing the specific URI. The MCP server then responds with the information requested.

Mei can now trace any lookup in her app by finding the URI placed in the ReadResourceRequest and matching it to the resource the server defines for that address.